**I was about to write my own summarizer for old chat turns. Does Anthropic already offer that?**

It does, as a beta feature of the Claude API called compaction. Once a conversation's input tokens reach the compaction trigger, which defaults to 150K, the API automatically summarizes earlier context. The work happens server-side, so you don't write the summarizing step yourself.

Check your model first. Compaction is available on Fable / Mythos 5/5.1/5.2, Opus 4.6+ and Sonnet 4.6+, so `claude-opus-5-6` qualifies, for example.

One job stays with you. The API returns a `compaction` block, and you must pass it back on subsequent requests. Append the full `response.content` to your message history as the assistant turn, because storing only the text drops that block.